**Q: I switch between a personal and a work account in the Claude iOS app. Will my custom widgets keep what I typed into them?**

Some will. For Home Screen widgets made with Claude (beta on the Pro, Max, and Ultra plans), switching to another account or organization erases the entered data if the widget uses a connected app, uses your location, or gets its content from a scheduled task or a chat. Switching back doesn't restore it.

Any other widget keeps its counts, streaks, and lists until you switch back. A plain water tracker that uses none of those sources, for example, holds on to its count. Signing out is different: it erases entered data regardless of widget type.